**The auto memory toggle says "can't be turned on here." I turned it off with the same toggle, so why is it stuck?**

You are in one of two kinds of Claude Code session where the `/memory` toggle works in one direction only. It turns auto memory (Claude's self-written notes) off but not back on in a background session, or in a session that another Claude Code session started, such as when Claude runs `claude` through its Bash tool. While auto memory is off there, the toggle reads:

```text
off · can't be turned on here; use a session started outside Claude Code
```

To re-enable it, run `claude` directly in your terminal, open `/memory`, and use the toggle in that session.